Given `scope_id: session.id`, the Anthropic SDK method `client.beta.files.list` returns the files belonging to that Claude Managed Agents session. The filter requires the beta header `managed-agents-2026-04-01`, and `client.beta.files` does not set it, so the call also takes a `betas` array holding that value. Managed Agents is in beta. In TypeScript-style object syntax, where `session` is an existing session:

```typescript
client.beta.files.list({
  scope_id: session.id,
  betas: ["managed-agents-2026-04-01"],
});
```